An overnight job that inspects a logistics company's routing scripts sometimes hangs: nine parallel Claude workers finish, one loses its connection, and the report never arrives.

The fix used in Claude's Python orchestration-mode example, where a main agent fans subtasks out to parallel subagent loops, is a timeout on each individual API call. The example sets `REQUEST_TIMEOUT_SECONDS = 600` and passes it to every subagent request. A dropped connection then degrades that one subagent, and the whole run does not stall behind it.

```python
REQUEST_TIMEOUT_SECONDS = 600

with client.messages.stream(
    model="claude-opus-5-6",
    max_tokens=64000,
    messages=messages,
    timeout=REQUEST_TIMEOUT_SECONDS,
) as stream:
    response = stream.get_final_message()
```

The 600 seconds bound a single request within a subagent's loop. Shell commands have a separate limit in the example, `BASH_TIMEOUT_SECONDS = 60`, which the local bash handler enforces.